**Troubleshooting Create External Key in the Claude API**

These entries cover `POST /v1/organizations/external_keys`, which creates a CMEK (customer-managed encryption key) config for an organization. The endpoint's specific error codes appear in the response body at `error.details.error_code`, and the general HTTP errors can occur as well.

**HTTP 403, `sandbox_egress_restricted`.** The call was sent from a Claude sandbox whose network access is restricted, and such a sandbox is not permitted to make this request. Run the call outside the sandbox, or use a sandbox that has unrestricted network access.

**HTTP 400, `user_profile_not_found`.** The request relies on a user profile (the object that stands for one of your customers) that either doesn't exist in the organization or has stopped being active. The profile may be named directly by ID, or reached through a resource bound to it, such as an External Key. Check the ID and the profile's status. Do not get past the error by deleting `user_profile_id` from a customer's request, because omitting that field is right only for your organization's own key.

**The key won't attach to a Workspace that has a user profile.** Look at `user_profile_id` on the key. A null value means the key was created unbound, so it can attach only to Workspaces with no user profile. A profile can't be added to an existing key, so the customer's profile ID has to be supplied at creation.

**An AWS ARN is refused on Claude Platform on AWS.** With `type: "aws"`, `kms_arn` must be the key's full ARN, 2048 characters at most. That platform rejects alias ARNs, and it requires the organization's own key to be single-Region.